**Shift handover: tonight's Claude Tag Bundle sync**

Notes for whoever picks this up in the morning. The sync job edits one Claude Tag Bundle with the Claude Tag API (beta, Claude Enterprise organizations only), and the Compliance API was on throughout. Three calls returned `503`. The table compares each call with the Activity Feed.

| Call | Result | In the feed | Status |
| --- | --- | --- | --- |
| Read the Bundle with `GET` | Succeeded | Nothing | Expected, because reads are never recorded |
| Resend the same instructions | Succeeded | Nothing | Expected, because nothing changed and no secret was sent |
| Edit refused before anything was stored | Refused | Nothing | Expected |
| Change instructions | Succeeded | `ccr_agent_proxy_profile_updated` | Done |
| Change repositories | `503` | `ccr_agent_proxy_profile_updated` with an empty list of repository changes | **Open** |
| Change plugins | `503` | Nothing | **Open** |
| Add a domain entry | `503` | `ccr_agent_proxy_rule_created` | **Open** |

None of the open rows can be settled from the feed.

- **Repositories:** a `503` can produce that empty list. Read the Bundle's repository lists.
- **Plugins:** a `503` might record no event, so silence proves nothing. Read the plugin list.
- **Domain entry:** a `503` can record events even if nothing was stored. Read the domain entries. Credentials behave the same way and are checked against the credential list.

When searching the feed, remember that `ccr_agent_proxy_profile_updated` covers instructions, repositories, and plugins only. Credentials and domain entries appear under `ccr_agent_proxy_credential_` and `ccr_agent_proxy_rule_` names. Filter on the Bundle's `id` in `profile_id`, keeping in mind that some replaced secrets are an exception to that field. Also note that a request that changes nothing is not exempt from recording if it sends a secret.